The Sessions endpoints of the Claude Compliance API sit under the path `/v1/compliance/apps/sessions` and deal with two kinds of sessions, local and remote. There are five of them, and every one is called with the HTTP GET method. Three concern local sessions and two concern remote sessions:

```
GET /v1/compliance/apps/sessions/local
GET /v1/compliance/apps/sessions/local/{local_session_id}
GET /v1/compliance/apps/sessions/local/{local_session_id}/messages
GET /v1/compliance/apps/sessions/remote
GET /v1/compliance/apps/sessions/remote/{claude_remote_session_id}/messages
```